**Briefing: EU Feeds for the reg-feed-watcher Skill**

*Subject:* EU entries in the source catalog of reg-feed-watcher, a skill in the regulatory-legal plugin of Anthropic's claude-for-legal repository. The catalog lists feeds that the plugin can watch, and its URLs were verified as of May 2026.

*Open feeds.* Two EU-level entries need no authentication. EDPB News, at `https://www.edpb.europa.eu/news/news_en`, offers two RSS feeds covering guidelines, opinions, enforcement summaries and binding decisions. The European Commission Press Corner delivers press releases, speeches and Q&As on the DSA, the DMA and AI Act implementing acts by RSS and email, and it has narrower sub-feeds by topic.

*Final texts.* For regulations and directives in their final form, the catalog points to EUR-Lex at `https://eur-lex.europa.eu/`, which carries Official Journal publications. Access is by RSS built from a search or by a webservice, and the webservice requires a free key.

*Data protection authorities (DPAs).* The EDPS, the DPA for EU institutions, appears as an HTML page with an RSS option. France's CNIL has a listed feed at `https://www.cnil.fr/en/rss.xml` for French DPA decisions, guidance and sanctions. Third-party indexes suggest that this feed exists, and the catalog says to verify it before relying on it. Germany's federal DPA, the BfDI, is HTML with no public RSS located.

*Warning.* ENISA, which covers cybersecurity and NIS2 guidance, discontinued its RSS feeds when its new website arrived. According to the catalog, email alerts are the only channel until a new subscription mechanism launches.